**Q: Where does the Deal Desk reference app create and remove agent sessions?**

Two route handlers in the Deal Desk `solution/` app (anthropics/cwc-workshops, `production-ready-agent`) handle Claude Managed Agents sessions. The file `app/api/sessions/route.ts` covers the collection as a whole: it implements `sessions.list` and `sessions.create`, with session creation taking the agent, the environment, resources and the vault. Operations on a single session live in `app/api/session/[id]/route.ts`, which implements `sessions.retrieve` and `sessions.delete`. Watch the folder names, since the plural `sessions` holds listing and creation while the singular `session/[id]` holds retrieval and deletion.